"Do we also need to track down a separate connector?" asked Devon, an IT administrator at a furniture distributor. His colleagues wanted Claude to work with the company's Airtable data, and he was drawing up a list of components to review before approving anything. He also wanted to know whether the connecting piece was an official one.

Both questions are answered by the Airtable plugin's entry in the Claude plugin marketplace, which states that the plugin "bundles the official Airtable MCP server." The server therefore comes packaged with the plugin, and the listing identifies it as the official Airtable one. On Devon's list, the plugin and the MCP server belong together as a single item. The page at https://claude.com/marketplace/plugins/airtable also carries a "View source" link for the plugin's source.